The General Translation connector for Claude supports two ways of translating. Claude can translate a piece of text on the spot, or it can upload source files and queue translations into the locales that a General Translation project uses. For queued work, Claude can check how far the translation has progressed, and it can download or review the translated files. General Translation is an AI localization platform for software teams.